"Professional Writing Standards" is a seven-item list in the Task 5 (Report Assembly) reference of the initiating-coverage skill, in Anthropic's anthropics/financial-services repository. The equity research report should be front-loaded, with the most important information first; data-driven, leading with numbers and metrics; specific, using concrete examples instead of generic statements; objective, presenting facts and acknowledging risks; and confident, stating views clearly with supporting evidence. The last two items call for active voice, as in "We estimate revenue will reach $500M", and precision, which means avoiding "might", "could" and "possibly".